**Briefing: The BigQuery Data Analytics Plugin**

BigQuery Data Analytics is a plugin listed in the Claude plugin marketplace on claude.com. Its maker, as named in the listing's "Made by" field, is Google LLC. The listing page is at claude.com/marketplace/plugins/bigquery-data-analytics.

The listing describes the plugin in a single sentence: "Connect, query, and generate data insights for BigQuery datasets and data." That sentence names three activities and one target.

- **Connecting.** The first stated use is to connect to BigQuery datasets and data.
- **Querying.** The second is to query those datasets and that data.
- **Generating insights.** The third is to generate data insights for them.

All three activities are directed at BigQuery, which is the only data system that the description names. The description is the listing's own statement of what the plugin is for.

Besides the description and the maker's name, the marketplace page carries an install count, which stood at 553 when the page was recorded, and a field labeled "Plugin source" with a "View source" link.

In summary, the plugin's name is BigQuery Data Analytics, its maker is Google LLC, it is listed in the Claude plugin marketplace, and its stated purpose is connecting to, querying, and generating data insights for BigQuery datasets and data.